**`NewUserMessage` and related helpers in the Claude API Go SDK v2**

`NewUserMessage`, `NewAssistantMessage`, `NewBetaUserMessage`, and the `ToParam` methods of `Message` and `BetaMessage` produce request messages, and they work in v2 as they did in v1. Although v2 (API version `2026-10-21`) turns `MessageParam` into a union with one type per role, code that builds its messages through these helpers needs no change. The JSON that the SDK sends for messages stays the same, with one exception: the order of the keys in a beta system message.